# Comparison: session settings and descriptive attributes of a deployment

The read-only attributes of `anthropic_beta_deployment`, a data source in the Anthropic Terraform provider (`anthropics/anthropic`, public beta), include two groups worth telling apart. One group concerns the sessions created from a Claude Managed Agents deployment. The other describes the deployment, which is a configured instance of an agent.

**Attributes about sessions**

| Attribute | What it reports |
|---|---|
| `environment_id` | ID of the environment where sessions run |
| `vault_ids` | Vaults that supply stored credentials |
| `initial_events` | Events each session is sent right after creation |
| `resources` | Resources attached to sessions, echoing the input minus write-only credentials |
| `async_tools` | Whether the agent can keep working and respond to messages while tool calls run |
| `budget` | Spend ceiling stamped onto each session |

Two of these need more detail. The `async_tools` setting applies to each session created from the deployment and has nested `enabled` and `disabled` attributes. The `budget` attribute is absent when no budget is set. When present, `budget.limit.max_list_cost` is the maximum list cost a session may accrue, with its `amount` in cents for USD. Negotiated discounts are ignored in favor of list price, so the cap fires at or before the actual charge.

**Attributes about the deployment**

| Attribute | What it reports |
|---|---|
| `id` | Unique identifier |
| `name` | Human-readable name |
| `description` | What the deployment does |
| `created_at` | Creation time |
| `updated_at` | Time of the last update |
| `metadata` | Arbitrary key-value pairs |

The `metadata` attribute is a Map of String and holds at most 16 pairs.